# Worked example: following a headless Claude Code 2.1.219 session

A developer writes a program that drives Claude Code 2.1.219 headlessly and reads its stream-json output. The program supplies MCP servers with `--mcp-config` and needs to track subagents, the additional agents spawned during the session.

**At startup**, the program reads the init event. Version 2.1.219 added `mcp_server_errors` to that event, listing the `--mcp-config` entries that config validation skipped. If one entry was skipped, it shows up there. A terminal run would print a startup warning about it.

**During delegation**, a subagent spawns a subagent of its own. This is allowed by default in 2.1.219, which raised the nesting depth from 1 to 3. On 2.1.217 it would not have happened by default, because that release stopped nested spawning unless `CLAUDE_CODE_MAX_SUBAGENT_SPAWN_DEPTH` permitted it.

**To see the nested work**, the developer sets `--forward-subagent-text`. Subagents spawned at depth 2 or deeper then appear in the stream. Each is keyed by its spawning Agent `tool_use` id, which the program uses to link the subagent to the call that created it.

**Mid-session**, the program registers another working directory through the SDK's `register_repo_root` control request. Once the directory is registered, the `DirectoryAdded` hook, new in 2.1.219, fires. The `/add-dir` command triggers the same hook.

**For a later run**, the developer wants no nesting at all and sets this in the environment:

```bash
CLAUDE_CODE_MAX_SUBAGENT_SPAWN_DEPTH=1
```